A developer at an insurance-claims software vendor builds an internal screen where reviewers examine flagged Claude conversations. The export writes a JSON answer to the bucket, and she wants to add the reviewer's name and a free-text comment for context.

Those additions would cost the whole answer. The flagged conversations come from Safety Cases, the reports of possible misuse that Enterprise Frontier Safeguards (EFS) on Amazon Bedrock delivers under `review-cases/`. A response containing any unlisted field is dropped. Six fields are permitted: `schema_version`, `case_id`, `submitted_at`, `determination`, `policy_categories` and `verdicts`. A finding of no violation looks like this:

```json
{
  "schema_version": 1,
  "case_id": "<id from the Case file>",
  "submitted_at": "2026-12-17T19:12:40Z",
  "determination": "no_violation",
  "policy_categories": [],
  "verdicts": []
}
```

The file is saved as `review-responses/CASE_ID.json` within 7 calendar days of the Case arriving. She keeps the names and comments in her own database.